Noor is writing a parser for her team's admin dashboard. It must read the reply that comes back after a new project area is created in their Anthropic organization, and she needs to know which fields to expect and which can be empty.

The Claude API's Create Workspace endpoint (`POST /v1/organizations/workspaces`) returns a Workspace object with these fields:

- `type`: always `"workspace"`
- `id` and `name`: strings
- `created_at`: an RFC 3339 datetime string
- `archived_at`: an RFC 3339 datetime string, or `null` if not archived
- `compartment_id`: the identifier of the encryption compartment
- `data_residency`: `allowed_inference_geos`, `default_inference_geo` and `workspace_geo`
- `display_color`: the hex color used in the Anthropic Console
- `external_key_id`: a customer-managed encryption key configuration ID, or `null`
- `tags`: string key-value pairs
- `user_profile_id`: the attached user profile's ID, or `null` if none

Her parser treats `archived_at`, `external_key_id` and `user_profile_id` as nullable.